**`isDesktopExtensionEnabled` in Claude Desktop on 3P**

`isDesktopExtensionEnabled` is a boolean managed-configuration key for Claude Desktop on 3P (third-party deployments), labeled "Allow desktop extensions" in the app and available since version 1.2581.0. It lets Claude Desktop load desktop extensions, which are `.dxt` and `.mcpb` files. The listed default is `false`. When the key is unset, extension loading is off in a third-party deployment and on otherwise. Turning it on in a third-party deployment loads only the extensions that are already installed; it does not let users install new ones.